Burying the lead, meaning placing the key point somewhere other than the start, is the most common mistake in stakeholder updates according to the stakeholder-update skill in Anthropic's product-management plugin. The skill's remedy is to start with the most important thing. It applies the same rule to bad news: if there is any, the update leads with it and does not hide it after good news.